**Q: A postmortem is a postmortem, right? I assumed I could just ask Claude Cowork for an incident review without saying who will read it.**

The reader matters, so name the audience at the start of your prompt. An engineering retro, which is the internal look back at an incident, and a review meant for customers are written in different registers. When you tell Claude Cowork up front that the review is customer-facing, the register changes, and you get the document your customer success managers (CSMs) forward rather than the engineering retro. A few words are enough, as in an opening such as "Draft the customer-facing incident review for INC-4417."